Quotes and estimates that sit unapproved in Jobber, Housecall Pro, ServiceTitan, JobNimbus, DripJobs or Roofr are the target of one piece of a Claude marketplace plugin. Connecting to those tools through Zapier, it chases the open items by drafting follow-up texts or emails for the customers who haven't yet approved. The plugin is Zapier for Home Services, and this component is named `estimate-follow-up`.